"Please give me access to the cataloging helper," reads a ticket at a regional library network. A developer is automating these requests for Claude add-ons and needs to know which ones a bot can fulfill.

With the Claude Enterprise Plugins API, the bot should branch on the plugin's `owner.type`. For `organization`, installation settings say who can use the plugin. The bot can set them for the whole organization or for one group with `POST /v1/organizations/plugins/{plugin_id}/installation_settings/{target}`, which needs the `write:plugins` scope.

For `user`, the plugin lives in one member's personal marketplace, and its shares say who can use it. The API exposes them read-only at `GET /v1/organizations/plugins/{plugin_id}/shares`. Only the owning member manages shares, and that happens in claude.ai. Those tickets should be forwarded to the owner.